`claude mcp add-from-claude-desktop` is the Claude Code command that brings over Model Context Protocol (MCP) servers you have already set up in Claude Desktop. MCP servers give Claude Code access to outside tools, databases, and APIs. When you run the command, an interactive dialog appears and you pick the servers to import.

```bash
claude mcp add-from-claude-desktop
```

The import is limited to macOS and Windows Subsystem for Linux (WSL). On those two platforms, the command finds the Claude Desktop configuration file in its standard location and reads the servers from it.